**Q: I didn't pick a starting folder for my Managed Agents session on Amazon Bedrock. Where do its tools begin, and how can I check?**

Read `working_directory` on the session object (beta). It is the absolute path in the sandbox where the session's built-in tools start. The request parameter of the same name defaults to `/mnt/workspace`, and null or an empty string selects that default too. In Anthropic's example, the Create Session request does not set it, and the response includes these fields:

```json
"title": "Claim 2291",
"working_directory": "/mnt/workspace"
```

The `title` field is a human-readable name for the session. It is null until set, and the example request set it to "Claim 2291".